To restore a lost Remote Control connection, go to the computer that runs the Claude Code session and see what state it's in. A stopped `claude` process has to be started again, after which you bring the session back. An interactive session that displays `Remote Control disconnected` also states a reason, and that reason determines which reconnect steps to follow. These checks are the response to the **Can't reach** or **Remote Control disconnected** message that claude.ai/code or the Desktop app shows when it loses contact with your machine.